A moving company's agent prices a job from three lookups: van availability, route distance and storage fees. The developer assumed the answers had to go back in the order they were requested, so the client sorts them and waits until all three requests have shown up. Sometimes the third never does.

Claude Managed Agents sessions created with async tools (`async_tools={"type": "enabled"}`) impose neither of those rules. The client can reply while the session is `running`, with no idle needed, and in any order: the route distance may go back before van availability even though it was asked for second.

Waiting for more calls is the one thing to avoid. The server can hold back a call until the client has answered others, so a client that waits for three can stall with two in hand. Each call should be handled when its event arrives, with its `user.custom_tool_result` sent once the result is ready.